**Inside a FHIR batch or transaction bundle, where does each entry say what the server should do with it? And does every entry need a resource body?**

Each entry carries a `"request"` object with a `"method"` and a `"url"`, such as `{"method": "POST", "url": "Patient"}`. Not every entry needs a body. In the examples from the `fhir-developer` skill of Anthropic's Claude for Healthcare plugin, POST entries include a `"resource"` to create, while GET entries contain only the `"request"`. A read entry looks like this:

```json
{
  "request": {"method": "GET", "url": "Patient/123"}
}
```

A create entry adds the resource beside its request:

```json
{
  "resource": {
    "resourceType": "Observation",
    "status": "final",
    "code": {"coding": [{"system": "http://loinc.org", "code": "8480-6"}]}
  },
  "request": {"method": "POST", "url": "Observation"}
}
```